**How Claude Code can turn into a general assistant**

Guidance on scoping changes, on adding or leaving out code comments, on handling security concerns and on running tests before calling work done is part of Claude Code's default setup. All of it is dropped by default when a custom output style is applied, because that style replaces the default one, and Claude Code then behaves more like a general assistant. Anthropic's "Steering Claude Code" (June 18, 2026) names the frontmatter setting that prevents the replacement:

```
keep-coding-instructions: true
```